After submitting a change to her lab's data-analysis tool, a graduate student named Adaeze keeps reloading a browser tab to see whether the automated tests have passed. She would like that information to appear where she is already working.

If the code is hosted on GitHub, Claude Code on desktop can show it. Anthropic announced on February 20, 2026 that users can monitor pull request status directly in the desktop app. Once Adaeze opens a pull request (PR), Claude Code tracks its status, including passes and failures of CI checks, the continuous integration checks that run automatically on proposed changes. Under the hood, the tracking uses the GitHub CLI, GitHub's command-line tool. Anthropic describes the feature as applying to code hosted on GitHub.